**Is a second integration needed for the newer workspaces?**

A port operator's developer maintains an internal directory of the spaces where teams keep related Claude chats, standing instructions and reference files. Some teams have moved to a newer style where Claude coordinates the work itself, and she has penciled in a separate connector.

These spaces are projects, which bundle related chats with custom instructions, knowledge base content, and attached files or text documents. For Claude Enterprise organizations, four Compliance API endpoints cover them: List projects, Get project details, List project attachments and Get project document content.

The same four also return projects in the new projects experience, in which Claude runs the work in remote sessions. Her connector keeps calling them with a Compliance Access Key that has `read:compliance_user_data`. It should allow for differences, such as attachments sorted by file path for the newer projects.